To see which security items in the Model Context Protocol (MCP) community were handed to their owning groups, which topics are still open, and which advisories came up, a contributor can read one monthly summary. The MCP Security Interest Group, which vets and routes MCP-specific security topics, produces that summary and calls it the digest.